Each time a person at Anthropic reads retained Claude customer data, the read is recorded in a log entry that is tamper-proof. A customer who wants to check for itself whether such human review took place can retrieve these entries, but retrieval is for customers who have a specific feature, Access Transparency.